Before routing traffic to Claude Opus 5.6, the engineer behind a camping-gear comparison site asks a colleague, "Do we need to do anything about how long data is kept?" Neither knows which agreement the company signed.

That agreement determines the answer, because Claude Opus 5.6 requires 30-day data retention unless the organization is eligible to use it with zero data retention (ZDR). On the Claude API there are three cases:

* **Standard data retention:** no change is needed.
* **Enterprise Frontier Safeguards ZDR:** the model can be used under this arrangement.
* **Legacy ZDR**, meaning any other ZDR arrangement: check eligibility before moving traffic.

Legacy ZDR is the case to watch. Not every such organization can use Claude Opus 5.6 under it, and some need approval or must accept terms first. A request that misses the requirement returns a 400 error.